All model usage at a video-captioning company already goes through Amazon Bedrock. A developer standing up an agent server in the company's cloud account hesitates at the step where the server needs a secret for model calls, because she has no Claude API key to give it.

Self-hosted Claude Managed Agents doesn't limit that secret to a Claude API key. The server holds an inference credential, which authenticates the server's model calls to your inference provider. It can be a Claude API key, your cloud provider's credential, or the token that your model gateway accepts. Model calls can go to Amazon Bedrock, Claude Models on Google Cloud (Google managed), Microsoft Foundry, or your own model gateway, while the Claude API is the default. She configures Amazon Bedrock as the provider and gives the server the cloud credential. Applications and workers don't need it.